**From a .tex file, a zipped project or no LaTeX at all to a checked PDF**

A user with a .tex file or a zipped LaTeX project can pass it to Claude through a link, and a user who has no LaTeX yet can have Claude write it. In both cases the document is compiled, and two things get checked before the PDF is handed over: the first page and the warnings. This workflow is the one claimed in the Claude marketplace listing for the plugin named LaTeX to PDF.